# How to Get from Open Questions to a Chosen Design with `/feature-dev`

Phases 3 and 4 of the `/feature-dev` command, in the Feature Development Plugin of anthropics/claude-plugins-official, turn an explored codebase into an agreed architecture. These steps describe your part and what Claude is instructed to do.

1. **Expect questions at this point.** The command places them early, once the codebase is understood and before design begins. Claude is told to replace assumptions with specific, concrete questions on ambiguities, edge cases and underspecified behaviors, and to wait for your answers before implementing.

2. **Work through the list.** Phase 3, Clarifying Questions, is labeled critical and carries the warning "DO NOT SKIP." Claude reviews the codebase findings and your original request for gaps in scope boundaries, integration points, error handling, edge cases, backward compatibility, performance needs and design preferences, and presents them as a clear, organized list. Design does not start until you reply.

3. **Let the architects run.** In Phase 4, Architecture Design, Claude is told to launch 2-3 code-architect agents in parallel. Their focuses differ: minimal changes (smallest change, maximum reuse), clean architecture (maintainability, elegant abstractions) or pragmatic balance (speed + quality).

4. **Read the comparison.** Claude is to review all approaches and decide which suits this particular task, weighing urgency, complexity, team context and whether the job is a small fix or a large feature. Its presentation should contain a short summary of each approach, the trade-offs between them, the concrete differences in implementation and a recommendation with reasoning.

5. **State your preference.** The phase ends with Claude asking which approach you prefer.